Senior developers on Chidi's team worry that an untested AI reviewer will leave comments nobody can trust. He asks how Anthropic introduces its own. According to Anthropic's article "The path to an AI-native SDLC", new AI reviewers at Anthropic start in shadow mode, and people approve their comments until they trust the reviewer. Shadow mode means the agent assesses live changes without taking action, and its output is compared with the team's decisions.

A product option exists for the same purpose. Claude Approvals (beta), which uses team-set rules and risk levels to decide who must approve each change and when Claude can approve it, has an observe-only mode. Chidi could start there while his developers build trust, and the article notes that shadow mode can continue after the first change ships.